**Retention policy in an MCP creation tool's description**

The description of a creation tool, meaning a Model Context Protocol (MCP) tool that creates server-side state and returns a handle to it, should state the server's retention policy. An example wording is "baskets expire after 24 hours of inactivity". Handles outlive any single connection, and putting the policy in the description lets the model see it when deciding whether to create state. This recommendation is non-normative guidance in specification version 2026-07-28.